**I just want to know whether my skill helps on average. Where does skill-creator's benchmark put the averages and the with-versus-without gap?**

They are in `run_summary`, the object in `benchmark.json` that holds statistical aggregates per configuration. Anthropic's skill-creator skill gives `with_skill` and `without_skill` each a `pass_rate`, `time_seconds` and `tokens` object with `mean` and `stddev` fields; the example in `schemas.md` has `min` and `max` too. A third key, `delta`, reports the differences as strings rather than numbers. This excerpt leaves out the time and token aggregates:

```json
"run_summary": {
  "with_skill": {
    "pass_rate": {"mean": 0.85, "stddev": 0.05, "min": 0.80, "max": 0.90}
  },
  "without_skill": {
    "pass_rate": {"mean": 0.35, "stddev": 0.08, "min": 0.28, "max": 0.45}
  },
  "delta": {
    "pass_rate": "+0.50",
    "time_seconds": "+13.0",
    "tokens": "+1700"
  }
}
```